**I'm writing an alert for dropped reasoning. What strings show up when a thinking block vanishes from the middle of a replayed history?**

Two places report it. The Claude API's preserved-thinking diagnosis header reads:

```
kind=predecessor_missing; pattern=not_applicable
```

The `prefix_diff.py` script, which compares a pair of requests, prints:

```
! messages[i] re-sent with a different set of thinking blocks
```

Match on the kind in your alert. This failure comes from the chain check, which verifies each `thinking` block against the thinking block that preceded it, and the `pattern` field only says `not_applicable`. Both strings describe a case where the rest of the prefix is intact and the set of replayed thinking blocks is what changed. The repair is to replay a contiguous window of the original blocks, dropping from the front or back only.